Code execution, the tool that lets Claude run commands and handle files in a sandboxed container, has the status Available in the Messages API for all models. Four platforms offer it: the Claude API, Claude Platform on AWS, Claude Models on Google Cloud (Anthropic managed) and Microsoft Foundry (hosted on Anthropic). One model-level difference concerns tool versions. Claude Haiku 4.5 lacks programmatic tool calling and REPL state persistence, so `code_execution_20260120` and `code_execution_20260521` behave like `code_execution_20250825` there.